Each quarter a financial analyst asks Claude small questions about her numbers, then pastes the answers into a memo she assembles by hand. With unified Claude, the Claude Enterprise experience that combines chat and Cowork, she can hand over the whole job. When a request needs code or files, Claude does the work and returns a finished document, analysis or deck for her to review.

She might write: "Analyze this spreadsheet, flag the three biggest variances from last quarter, and put the findings in a short memo." Claude produces the memo, and she reviews it before using or sharing it. If she only asks what a term means, that quick question still gets a quick answer.

Organizations that use zero data retention for Claude Code, the HIPAA-ready configuration, or customer-managed encryption keys can't get unified Claude yet.